**MCP revision 2026-07-28 and Claude file transfers**

MCP revision 2026-07-28 is the protocol revision that an MCP server must serve, over Streamable HTTP, for file transfers with Claude. The server offers it along with the revisions it serves today rather than in place of them. The server's library has to be a version that supports 2026-07-28. Receiving uploads, meaning files sent from Claude to a tool, adds one more library requirement: a tool must be able to return an `input_required` result with the developer's own `_meta`. File transfers use an experimental MCP extension.